**Troubleshooting: First Run of the Claude Academy Eval Pipeline**

These entries cover the Python eval pipeline from the course "Building with the Claude API", which runs each test case in a dataset through Claude and records a score for the output.

*The run seems slow.* A wait is expected. Even with Claude Haiku, processing a full dataset can take around 30 seconds. Let the run finish before assuming that something has hung.

*It is unclear what the results contain.* Print them with indentation:

```python
print(json.dumps(results, indent=2))
```

The result is an array with one object per test case. Each object has three keys: `output` holds Claude's complete response, `test_case` holds the original test case that was processed, and `score` holds the evaluation score.

*Every test case scores 10.* Check the function that runs and grades a single case, `run_test_case`, for these lines:

```python
# TODO - Grading
score = 10
```

That value is hardcoded so that the pipeline can be tested end to end before a grader is written. Good and bad answers receive the same number, so the scores mean nothing until actual grading logic replaces the placeholder.

*The `output` values are much longer than needed.* Look at the prompt template. The starting version is only this:

```python
prompt = f"""
Please solve the following task:

{test_case["task"]}
"""
```

It contains no formatting instructions, so responses are likely to be more verbose than required. The remedy is to iterate on the prompt design and refine the template.